**Handoff note: what to know about session tags before you take over**

You're inheriting the part of our Compliance API integration that reads tags on remote sessions, such as cloud Cowork sessions in our Claude Enterprise organization (coverage of some products is in beta).

A tag is a label such as a cost code. Users set tags on sessions that they own and that aren't in a project, and the feature is limited to eligible Claude Enterprise organizations. Both `GET /v1/compliance/apps/sessions/remote` and `GET /v1/compliance/apps/sessions/remote/{session_id}/messages` return a `tags` object in the same format as a chat's:

```json
"tags": {
  "cost_code": "CC-4410"
}
```

For a single session's current values, read `session.tags` from the second endpoint, which returns the transcript. When the API can't read even one session's tags, the entire request fails with a 503, so retry with backoff.

Treat `{}` as ambiguous. It is what an untagged session shows, but it can also appear in cases such as a session in a project, a session stored under a customer-managed encryption key, or an organization that isn't eligible for tags. The transcript response can't settle the project question, because its `claude_project_id` is always `null`. Check the list endpoint for that.

Changes are announced in the Activity Feed as `ccr_session_tags_updated`, which has three limits:

1. It carries the IDs of the changed tag keys only, with no key text and no values.
2. A session moving into or out of a project doesn't record it.
3. If the session is one that a chat continues in, the tag change is recorded as `claude_chat_tags_updated` instead.